**How the host computer of a Remote Control session gets its credential**

A developer whose account requires verified devices might wonder how the computer hosting the local Claude Code session is credentialed, as opposed to the phone or browser that connects to it. Signing in to the CLI takes care of it: at that moment the machine is issued its own credential automatically. This is the terminal side of Trusted Devices, the setting that guards Remote Control access.